Which connection string should `pg_dump` get when you back up self-hosted Claude Managed Agents on Kubernetes before upgrading? It should carry no password, because the command asks for one at a prompt, and if it names a certificate, the path has to lead to a copy on your backup machine. The starting value comes from the server values file (`cma-server-values.yaml`). Look at `migrate.database.url` first, and turn to `database.url` if that setting is absent.